**What the `efs-2026-10-01` beta value enables when creating a Workspace**

Three choices about a new Claude API Workspace depend on sending `efs-2026-10-01` in the `anthropic-beta` header: whether Anthropic's human review applies (`human_review`), where retained inference data goes (`safeguards_storage`), and where transcript copies go (`transcripts_storage`). Null is not accepted for any of them or for the object that wraps them. That object is the `inference_data_privacy` parameter of the beta Create Workspace endpoint.

```
POST /v1/organizations/workspaces
anthropic-beta: efs-2026-10-01

{"name": "Research", "inference_data_privacy": {"transcripts_storage": {"type": "internal"}}}
```